Deshawn runs operations for a small property management firm and codes on the side. He got a short bug-fixing agent working, but his real goal is something that helps with the flood of tenant emails, and he would like to read a finished project before designing his own.

Complete example agents for the Claude Agent SDK are published on GitHub in the `anthropics/claude-agent-sdk-demos` repository, at https://github.com/anthropics/claude-agent-sdk-demos. The collection includes an email assistant, a research agent and more. The email assistant is the closest match to his goal, while a colleague who gathers information for reports would start with the research agent.

For his own build, Deshawn can use either SDK. The Python package is `claude-agent-sdk` and needs Python 3.10+, and the TypeScript package is `@anthropic-ai/claude-agent-sdk` and needs Node.js 18.14+.